**Independent Safety Monitor (ISM)**

An Independent Safety Monitor (ISM) is "a physician, nurse, or other individual with relevant expertise whose primary responsibility is to provide independent safety monitoring in a timely fashion." That definition comes from a footnote in the clinical trial protocol template for Phase 2 and 3 trials, `FDA-Clinical-Protocol-Template.md`, which is an asset of the clinical-trial-protocol skill in Anthropic's anthropics/healthcare GitHub repository. The skill generates preliminary clinical trial protocols for medical devices or drugs.